Reading a transcript of her desktop agent, Aaliyah, a platform administrator, spots the internal host name and a session token. Her VNC library had thrown a connection error, and its full message went into the conversation.

That is how the beta computer toolset (`computer_toolset_20260801`) in the Anthropic Python SDK treats failures. When a tool raises `ToolError` (from `anthropic.tools`) or any other exception, the text reaches the model unredacted and the run continues. An exception's message can carry screen content, a host name or a session token, so error text should be kept to fixed phrases. In her `BetaAbstractComputerToolset20260801` subclass, she catches the library's failure and raises her own wording.

```py
from anthropic.tools import ToolError

def type(self, context: BetaToolsetCallContext, input: BetaComputerTypeInput) -> None:
    try:
        self.backend.type(input.text)
    except Exception:
        raise ToolError("Typing failed.")
```

`ToolsetUsageError` is the exception to this rule: it propagates and stops the run.